Shortly before a board meeting, a nonprofit director named Samir drops a revised budget spreadsheet into SharePoint using his work account. He immediately asks Claude to compare it with last year's version. Claude finds the old spreadsheet and reports nothing for the new one. Samir wonders whether the upload went wrong, yet the file opens fine in Microsoft 365.

Claude looks through SharePoint and OneDrive by way of the Microsoft 365 connector. Documents that were uploaded recently can take time to index, which means a brand-new file may be missing from what Claude finds at first. The step to take for a fresh upload is to wait and then retry the request. Samir turns to the meeting agenda for a while and asks Claude for the comparison again later.